**Which Claude skill covers NPI, ICD-10, CMS coverage and CPT checks?**

CPT Codes, the CMS Coverage Database, ICD-10 Lookup and the NPI Physician Registry are four checks that can be run on a prior authorization request packet with Claude. The skill that includes all four among its initial checks is the Prior Auth Review sample skill, also known as the Prior Authorization skill. Its results on each of the four are intended for verification by a human reviewer.